**When one edit reaches several packages of a monorepo**

A developer whose single change crosses package boundaries has two things shaping the outcome in Claude Code. One is how the work is scoped and sequenced: what gets handed to Claude together, and in what order. The other is visibility, meaning the instructions and files available to Claude. Visibility comes from repository configuration: CLAUDE.md instruction files placed per directory, deny rules that block reads of paths like build output, and sparse worktrees that check out only the directories a task needs. Task scoping and sequencing matter in addition to that configuration.